**A finding vanished from a Claude Security scan project. How do I check whether a person removed it?**

Filter the Compliance API activity feed for deletions:

```
GET /v1/compliance/activities?activity_types[]=claude_security_finding_deleted
```

A `claude_security_finding_deleted` activity means that a user permanently deleted a Claude Security finding. `finding_id` names the deleted finding (for example `"find_..."`), `scan_project_id` names the scan project it belonged to (for example `"spj_..."`), and `actor` shows who did it.

The activity can also include `access_via`, which takes one of `"owner"`, `"member"`, `"organization_share"`, `"organization_admin"`, `"organization_capability"` or `"unspecified"`. That field is optional and may be null. Findings that were resolved or reopened are logged under a different type, `claude_security_finding_updated`.